**Will the overnight check still wake up?**

Before going home, a release engineer leaves a background Claude Code session waiting to check a build again later. She worries that an update or a shortage of memory will stop it. She also wants to rename another session that is in the middle of a turn.

Claude Code 2.1.290 addressed both concerns. Background sessions waiting on a scheduled wakeup, the kind that `/loop` sets, are now left running through updates and low memory. The reason is that being restarted or shut down could silently lose the wakeup.

The same release changed what happens when `/model`, `/effort` or `/rename` is sent from `claude agents` to a busy background session. These commands now apply right away, without a confirmation, where they previously took effect when the turn ended. Her rename therefore lands immediately.